# Questions about missing or stalled sessions in the self-hosted Claude Managed Agents console

The console is the webpage that a self-hosted Claude Managed Agents server serves at its API address.

**Where do I open a session that an application started through the API?**
Select **Sessions** in the sidebar, and then select the session you want.

**Why can't I find the quickstart's agent or session?**
They were created with the server API key, and anything of that kind appears only to administrators. Visibility in the console follows your role, as it does in the API. Administrators see everything on the server. Someone with the `developer` or `user` role sees all environments, but among agents, sessions, vaults, memory stores, and skills sees only those created under their own sign-in.

**Will items from platform.claude.com show up here?**
No. The Claude Console at platform.claude.com is a different console, and the one on your server shows only what is on your server.

**The session's badge says Idle before the work is finished. What should I check?**
Look for a tool call that is waiting for you. While one waits, the badge says **Idle**, and the call's card shows **Approve** and **Deny**.

**Why is my blank agent's first tool call not running?**
Built-in tools such as `bash` run on a worker. If no worker is polling the session's environment, that first call waits until one runs it. An administrator can see an environment's workers on its **Workers** tab.